A catering group on Claude Enterprise keeps a lookup table that turns plugin scan findings into friendly messages for staff. A developer is about to upgrade the SDK and wonders whether the table's keys will still match.

They may not. When the Plugins API left beta on December 14, 2026, the spelling of `content_scan.reason` came to depend on the `ce-plugins-2026-09-01` beta header. SDK and `ant` CLI releases that sent the header got hyphens, such as `credential-exposure`. Requests without it, which must carry a valid `anthropic-version` header, got underscores, such as `credential_exposure`.

Code that compares these values should be checked before the upgrade. In Python, the lookup can accept both spellings by normalizing the reason string first:

```python
MESSAGES = {"credential_exposure": "The scan flagged exposed credentials."}

def describe(reason):
    return MESSAGES.get(reason.replace("-", "_"), reason)
```